**Raw schema input, defined**

Raw schema input is one way to use structured outputs, the Claude Platform feature that holds Claude's response to a JSON schema sent with the request. The schema travels as plain JSON. It serves three origins: a schema stored in a file, one lifted from an OpenAPI spec, and one that code assembles while the program runs. What these have in common is that no type in the developer's programming language stands behind them.